**Listing and stopping Claude Tag routines**

Claude Tag reports which routines exist in a channel when someone asks it. Routines are tasks that it runs on a schedule, such as posting a metric chart each morning. Ask for the list and look through it before you add another routine to the channel. To end one, tell Claude Tag to stop it and identify the routine by name.